**Decision guide: which permission policy for which tool in Claude Managed Agents**

Every tool on a Claude Managed Agents agent has a permission policy: `always_allow` runs calls automatically, `always_ask` waits for your approval, and `auto` has the server evaluate each call. Three questions settle the choice.

**1. Must a person see the call before it runs?** Choose `always_ask`. Under `auto`, a call that the server determines to be safe executes as it would under `always_allow` and never reaches your client. A custom tool is the exception, because your application executes it: its call arrives marked `allow`.

**2. Can an untrusted end user's words enter the session as yours?** Text relayed in a `user.message` event or in a `user.define_outcome` description is read as your intent and can get a call allowed. Any tool that you would not let that user run unreviewed needs `always_ask`.

**3. Does the tool reach a third-party service over MCP?** An `mcp_toolset` defaults to `always_ask`. Switching it to `auto` lets calls to that service run with no one reviewing them, so do it only when fewer approvals are wanted.

`{"type": "auto"}` fits wherever a `permission_policy` is accepted: a toolset's `default_config`, one `configs` entry (on the agent toolset or an `mcp_toolset`), or a custom tool. The answers can therefore differ by tool:

```json
{
  "mcp_servers": [{ "type": "url", "name": "github", "url": "https://mcp.example.com/github" }],
  "tools": [
    {
      "type": "agent_toolset_20260401",
      "default_config": { "permission_policy": { "type": "auto" } },
      "configs": [
        { "name": "bash", "permission_policy": { "type": "always_ask" } },
        { "name": "web_fetch", "enabled": false },
        { "name": "web_search", "enabled": false }
      ]
    },
    {
      "type": "mcp_toolset",
      "mcp_server_name": "github",
      "default_config": { "permission_policy": { "type": "auto" } }
    }
  ]
}
```

Here `bash` waits for approval, the web tools are off, and the server evaluates the remaining built-in tools and the `github` tools.